Token billing in Claude Managed Agents uses the standard per-model rates from Claude's model pricing, and a separate session runtime charge is added on top. A session on Claude Opus 5.6 therefore pays $4 per million input tokens and $20 per million output tokens. Prompt caching multipliers carry over unchanged. The price of a cache read depends on the model: $0.20 per million tokens on Claude Opus 5.6, $0.50 on Claude Opus 5, and $0.10 on Claude Sonnet 5.6. On Amazon Bedrock, AWS bills the usage and these Managed Agents rates don't apply.